**Q: I saw something called "Instagram Reels Skills - Automations.app" in the Claude marketplace. What do you actually get with it?**

It is a plugin that bundles 12 instruction-only skills for making Instagram Reels. The listing describes their coverage as concepts, hooks, scripts, storyboards, pacing, captions, covers, accessible editing, production briefs, series, Insights analysis and creative tests, so the set runs from early ideas through to looking at results. Among the individual skills named in the listing are `reels-concept-angles`, `reels-caption-cta`, `reels-cover-frame`, `reels-accessible-audio-text`, `reels-creative-experiment` and `reels-editor-handoff`. The plugin's marketplace page carries an "Add to Claude" link.